`BetaJSONSchemaOutputFormat()` makes the Claude Go SDK transform a JSON schema that was written as a map. It applies to structured outputs, the feature that has Claude's response follow a schema sent with the request, and it is used on the beta API. A map of the following form is the kind of schema to pass through it.

```go
schema := map[string]any{
	"type":                 "object",
	"properties":           map[string]any{"name": map[string]string{"type": "string"}},
	"required":             []string{"name"},
	"additionalProperties": false,
}
```